A spreadsheet is going around a newsroom's engineering team, ranking Claude models for a tool that turns council meeting transcripts into briefs. Its columns are tokens per second and delay to the first token. Neither says how long an editor waits for a usable brief. Candidate models for a latency change on the Claude API should be compared in seconds per completed task, measured on an eval (a fixed set of transcripts with scored results). Output tokens per task belong in the column beside it. That second figure explains the first: a model with a high output speed that writes several times as many tokens can end up no quicker. The team should run each candidate on the same transcripts, fill in both columns, and count any added cost of a larger model against its cost limit.